**Q: Long replies from my Zoom Team Chat bot get cut off. I seem to remember a limit of 4096 characters. Is that the cause?**

You remember correctly. The Team Chat troubleshooting guide in the Zoom plugin for Claude, from Anthropic's knowledge-work-plugins repository, attributes truncated or garbled messages to exceeding the 4096-character limit or to special characters. Its sanitizing function handles both: it trims the message, strips control characters with the regex `/[\x00-\x1F\x7F]/g`, and cuts the result with `.substring(0, 4096)`.

```javascript
function sanitizeMessage(message) {
  return message
    .trim()
    .replace(/[\x00-\x1F\x7F]/g, '')  // Remove control chars
    .substring(0, 4096);                // Enforce limit
}
```